An engineer at a publishing company runs manuscripts through Claude in overnight batches. To find declined items, his script searches the output text for apologetic phrases, and it keeps missing cases.

On Claude Platform, a refusal is a response with its own defined fields, so he has something more exact to check than wording. The "Refusal responses" page of the "Refusals and fallback reference" lists those fields and explains when a refusal arrives. It also describes how a refusal shows in four settings: batches, threads, compaction, and Managed Agents. For the overnight job, he looks up the refusal fields and how refusals appear in batches, then rewrites his check around them. If the company later adopts Managed Agents, the same page covers how refusals show there.